**The customer-research skill: purpose and output**

Anthropic's knowledge-work-plugins GitHub repository contains a customer-support plugin, designed primarily for Cowork, Anthropic's agentic desktop application, and also usable in Claude Code. Among its skills is customer-research, which carries out multi-source research on a customer question, a product topic or an account-related inquiry. It synthesizes findings from all available sources, attributes them clearly and scores confidence in the result.

A user calls it with a single argument:

```
/customer-research <question or topic>
```

The skill's description names four occasions for using it. One is when a customer asks something that has to be looked up. Another is when investigating whether a bug has been reported before. It also suits checking what a specific account was previously told, and gathering background before drafting a response.

The output is a structured research brief, which Claude is told to compile under a heading of the form `## Research: [Question/Topic]`. The brief opens with the Answer, which is meant to be clear and direct and to lead with the bottom line. Directly beneath it sits a Confidence rating of High, Medium or Low, along with an explanation of what drives that level. Key Findings follow, grouped by the source they came from. Context & Nuance holds caveats, edge cases and additional context that matters, and Sources lists each source with a note on what it contributed. The last two parts are Gaps & Unknowns and Recommended Next Steps.